After each training webinar, an education coordinator wants attendee feedback pulled out of Zoom and into her quarterly report. She asks the contractor writing the integration which permissions allow it.

Zoom's classic OAuth scopes, the named permissions granted to an app, include two in the Survey Management category: `survey:master` and `survey:read:admin`. The Zoom plugin in Anthropic's knowledge-work-plugins repository records them in `classic-scopes.md`, where both have the description "View survey information". They also cover the same four APIs: "Get surveys", "Get survey info", "Get survey instances" and "Get survey answers".

For the report, the contractor needs "Get survey answers", which is listed under either scope. All four APIs retrieve information, and the category lists no call for creating or changing a survey.